**Timeline of a design batch in the canva-creator skill**

The canva-creator skill, in the small-business plugin of Anthropic's knowledge-work-plugins repository, sets an order for making Canva designs. Designs are created by autofill, in which `POST /autofills` fills a template's text and image fields.

**First: the calendar.** The skill has Claude build the content calendar and warns against launching all autofill calls straight afterward. In the gotchas file's example, half the designs come back with empty image placeholders because the product photos were never uploaded.

**Next: the fields.** Claude lists every autofill field slot by slot, uploads whichever product images are missing, and confirms all values with the owner.

**Then: generation.** With every field pre-populated, all requests in the batch are fired at the same time. Sequential generation would cost the owner N round trips where parallel generation costs one, so the selection is presented after all jobs complete.

**After the jobs finish: verification.** A job marked `status: success` may still hold stock graphics, so each design is exported to a permanent PNG and checked by eye before the owner sees it.

**Last: display.** The skill gives Claude two acceptable ways to show the work. One is to let the native Cowork carousel render the tool result automatically. The other is to embed the permanent export URL obtained from `POST /exports`. As the final fallback, Claude links to the design's permanent edit URL:

```
https://www.canva.com/d/{design_id}
```